**When a plugin change pauses with a warning**

A user closes the `/plugin` menu in Claude Code, sees a warning, and finds that the change hasn't taken effect. This happens when applying the change would force the whole conversation to be read again without the prompt cache, so Claude Code holds back. The step being paused is `/reload-plugins`, which closing the menu starts without the user typing it. A user who accepts the cost can apply the change with this command, and the slower, more expensive turn is the first one afterward:

```
/reload-plugins --force
```